While testing a Python MCP (Model Context Protocol) server, a developer often needs to recall what has been tried so far or to perform a previous operation again. The Python MCP SDK's browser-based MCP Inspector supports both by showing earlier calls, on the left side in its version 1 layout. This record is the inspector's history of tool calls.